**My file is called `mcp-proxy.yaml`, but the volume line says `mcp-gateway/config.yaml`. Typo?**

Both names are correct. The left side of the mount is the file on your machine, and the right side is where it appears in the container. This is the proxy service from the Docker Compose quickstart for MCP tunnels on Claude Platform (research preview):

```yaml
mcp-proxy:
  image: us-docker.pkg.dev/anthropic-public-registry/images/mcp-proxy@sha256:d243d30642d39857a0579e465cb3b9bf3ae7c1141e83143bb6856777a31467a5
  volumes:
    - ./config/mcp-proxy.yaml:/etc/mcp-gateway/config.yaml:ro
    - ./data:/data:ro
  restart: unless-stopped
```

So `./config/mcp-proxy.yaml` becomes `/etc/mcp-gateway/config.yaml`. The second volume exposes `./data`, which holds the TLS certificate and key, as `/data`. The `:ro` suffix makes each of the two mounts read-only. The image is `mcp-proxy` under `us-docker.pkg.dev/anthropic-public-registry/images`.